Rosa runs a one-person business selling a writing assistant that calls the Claude API directly at api.anthropic.com with an API key. A customer emailed to close their account, and she wants to remove their user profile from a terminal without writing a program.

One curl command to the Delete User Profile endpoint, documented in the beta part of the Claude API reference, does the job. Rosa first makes sure her app has stopped sending that profile's ID. She then sets `USER_PROFILE_ID` to the `uprof_...` value and `ANTHROPIC_API_KEY` to her key, and runs:

```bash
curl https://api.anthropic.com/v1/user_profiles/$USER_PROFILE_ID \
    -X DELETE \
    -H 'anthropic-version: 2026-10-21' \
    -H "Authorization: Bearer $ANTHROPIC_API_KEY"
```

The key travels as a bearer token in the `Authorization` header. A 200 response containing `"type": "user_profile_deleted"` signals success.